**Q: Can my PHP middleware tell the Anthropic SDK "try that attempt again" without me writing a loop?**

Throw `Anthropic\Core\Exceptions\RetryableException` from the middleware. The Anthropic PHP SDK responds by retrying the attempt, and once no retries remain it throws that same exception to your code unchanged.

This is one of only two exception types that the SDK treats specially when a middleware throws. The other is a PSR-18 `ClientExceptionInterface` (PSR-18 is the HTTP client standard the SDK uses). The SDK handles it as a connection error, so your code sees an `APIConnectionException`. Any other exception thrown by a middleware reaches your code exactly as it was thrown.